**Q: Say my agent goes quiet for ten minutes in the middle of a session. I assume the thread is gone by then and I have to send everything again?**

That's correct. In the Messages API's message threads feature, a thread expires 5 minutes after its last request, so a ten-minute pause outlasts it. A thread is the conversation that Anthropic holds in memory between turns so that your agent can send only new messages. Once it has expired, your client resends the full conversation, and that request starts a new thread. The 5 minutes are counted from the most recent request, not from when the thread began. Anthropic describes message threads as best for active sessions where latency matters.